**Q: What do skills and tools look like inside a Managed Agents session object on Amazon Bedrock?**

Both appear as arrays under the session's `agent` field. The example response from the beta Amazon Bedrock Archive Session endpoint shows one of each:

```json
"skills": [
  {
    "path": "/opt/company-skills",
    "type": "sandbox_path"
  }
],
"tools": [
  {
    "configs": [],
    "default_config": {
      "enabled": true,
      "permission_policy": {
        "type": "always_ask"
      }
    },
    "type": "agent_toolset_20260401"
  }
]
```

The skill entry has type `sandbox_path` and a `path` of `/opt/company-skills`. The tools entry has type `agent_toolset_20260401`. Its `default_config` sets `enabled` to `true` and holds a `permission_policy` whose type is `always_ask`, while `configs` is an empty array. These are the values of that sample agent.